`web_search` and `web_fetch`, the web tools in Claude Managed Agents (beta), take their settings from the agent toolset's `configs` entry. There, `enabled` switches a tool on or off, `allowed_domains` and `blocked_domains` limit the sites it can reach, `user_location` localizes search, and `max_content_tokens` caps how much fetched content comes back. One more restriction lives outside the toolset: if the environment uses `limited` networking, its `allowed_hosts` list applies to both tools as well.